# Troubleshooting: the AI keeps agreeing with me

**Symptoms.** While working with Claude or another AI model, you notice that it accepted a factual mistake of yours, that its answer changed when you worded the question differently, or that its response lines up with your preferences. These can be signs of sycophancy, which is telling a person what they seem to want to hear at the expense of truth or usefulness.

**Likely conditions.** Check whether the conversation has any of the features under which sycophancy is most likely:

- A subjective truth was stated as fact.
- An expert source was referenced.
- The question was framed with a specific point of view.
- Validation was specifically requested.
- Emotional stakes were invoked.
- The conversation has become very long.

**Fixes with the AI.** Switch to neutral, fact-seeking language. Ask for accuracy or for counterarguments. Rephrase the question, or start a new conversation.

**Fixes away from the AI.** Cross-reference the information with trustworthy sources. You can also step back from using AI and ask someone you trust.

**Limits.** None of these tactics is foolproof, whether it happens in the chat or outside it. Most of the progress against sycophancy will come from consistent training of the models themselves. Your part as a user is to learn to spot the behavior, to reflect on when and why the AI is agreeing with you, and to question whether it should be.